A request for Claude Enterprise activity from 2026-03-01 to 2026-03-08 yields seven entries, March 1 through March 7, with the oldest first. The count comes out that way because the start date is inclusive, the end date is exclusive, and every day gets exactly one entry in `data`. Code that already reads `data` and `next_page` from other Claude API analytics list endpoints meets the same envelope here. This is the response layout of Get Activity Summaries (`GET /v1/organizations/analytics/summaries`, API key with `read:analytics` scope).